**Q: How many places can system-level instructions go in a Claude API request? I only knew about one.**

There are two. The first is the top-level `system` parameter of `client.messages.create` in the TypeScript SDK. The second exists only on models that support mid-conversation system messages: you append a `{ role: "system", ... }` entry to `messages` to deliver an operator instruction that arrives after the conversation has begun.

That appended entry has placement rules. It has to follow a user message, or an `assistant` message that ends in server-tool use. It also has to be either the last item in `messages` or be followed by an `assistant` turn. It can never sit at `messages[0]`, so instructions for the start of a conversation go in the top-level `system` parameter.